**Starring and unstarring items in Linear**

Issues, projects, cycles, labels and documents can each be starred through Linear's GraphQL API, where a starred item is called a favorite. Starring is done with `favoriteCreate(input: {issueId | projectId | cycleId | labelId | documentId})`, where the vertical bars separate alternative ID fields. Unstarring uses `favoriteDelete(id)`. To see what the user has already starred, the query is `favorites(first)`. Anthropic's claude-tag-plugins repository records these three operations in its `linear-api` skill.